Fast mode has premium pricing, and Claude Managed Agents sessions pay it when the agent's `model.speed` is set to `"fast"`. The setting belongs to the agent, so it determines the pricing of the sessions that run that agent. Session tokens are otherwise billed at the model's standard rates, with prompt caching multipliers applied as usual. On Amazon Bedrock, AWS bills Claude Managed Agents usage, and Anthropic's Managed Agents rates are not the ones charged.